"Claude in Academy" is an organization setting for Claude Academy (academy.claude.com), Anthropic's site for courses and tutorials on AI and Claude. It decides whether the organization's members can use the site's Claude-powered features. Those features are asking Claude questions about what they're learning, and the lesson tools that turn a passage into a diagram or quiz the learner on it. With the setting off, members don't see these features. Signing in, taking courses, and earning badges all keep working.